**`BaseUrl`, `ApiKey` and `AuthToken`: variables and defaults**

`BaseUrl` is the only one of these three client properties in the Anthropic C# SDK that ships with a default, `"https://api.anthropic.com"`, and its environment variable is `ANTHROPIC_BASE_URL`. The two credential properties for the Claude API have no default value. `ApiKey` corresponds to `ANTHROPIC_API_KEY`, while `AuthToken` corresponds to `ANTHROPIC_AUTH_TOKEN`. All three are properties of `AnthropicClient`.